# Design note: a small viewer for Claude API review notices

This note records four decisions for an internal tool that displays compliance review notices, the messages Anthropic sends to an organization. The tool reads them one at a time from the beta Get Review Notice endpoint of the Claude API, `GET /v1/compliance/review/notices/{notice_id}`.

**No polling for edits.** A notice doesn't change after Anthropic sends it. The viewer therefore has no reason to re-fetch a notice to look for revisions, and it has no "last edited" column.

**One label for 404.** The endpoint answers with an identical 404 whether the notice doesn't exist or the API key can't list it. An early mockup showed "No such notice" in this case, which is only one of the two possibilities. The viewer now shows "Not found, or not listable with this key."

**Parsing follows the example shapes.** In the endpoint's example response, `kind` is an object such as `{"type": "response_requested"}`, so the viewer reads `kind.type` and keeps it separate from the top-level `type`, whose value is `"compliance_review_notice"`. It treats `case_ids` as an array of strings and renders it as a list. It parses `created_at` and `respond_by` as timestamps like `"2019-12-27T18:11:19.117Z"`.

**Optional headers stay configurable.** The endpoint takes two optional headers, so the viewer requires neither in its settings. `anthropic-version` is stored as a string, with `2026-10-21` as the value the tool sends. `anthropic-beta` is stored as an array of AnthropicBeta values and is omitted from the request when that array is empty.